The number 1025 matters when Claude's extended thinking is turned on with a thinking budget of 1024 tokens, the budget being the cap on tokens used for reasoning. It is the smallest valid value for another request parameter, which always has to be larger than the thinking budget. For developers calling Claude on Google Cloud's Vertex AI, the parameter under this constraint is `max_tokens`.